Two questions help when judging a tool for an agent built with Claude. Is it broad enough to be useful in several different contexts? Is it focused enough to do meaningful work once Claude combines it with the other tools? A tool should pass both tests. The Claude Academy course on Claude with Google Cloud's Vertex AI calls this balance the right level of abstraction and says an agent's flexibility emerges naturally from it.